`tool_use_id` on a `tool_result` block identifies the `tool_use` call it answers, which lets a Claude Agent SDK application link a `TaskCreate` call to its assigned task ID. Store the call's input in a pending map under the `tool_use` block's `id`. When the result arrives, remove the pending entry, stop if `is_error` is set or `task.id` is missing, and otherwise save the task as `pending`. In this TypeScript, `pendingCreates` and `tasks` are `Map` objects and `result` is the user message's `tool_use_result`.

```typescript
function handleToolResult(block: { tool_use_id: string; is_error?: boolean }, result: unknown) {
  const create = pendingCreates.get(block.tool_use_id);
  if (!create) return;
  pendingCreates.delete(block.tool_use_id);
  if (block.is_error) return;
  const out = result as { task?: { id: string } };
  if (!out?.task?.id) return;
  tasks.set(out.task.id, { ...create, status: "pending" });
}
```